**Q: I've spent years in NetSuite and lean heavily on SuiteQL. My impression was that the Claude marketplace listing for NetSuite has nothing for it. True?**

That impression is mistaken. SuiteQL appears by name in two of the tools on the NetSuite listing in the Claude marketplace:

```
ns_runCustomSuiteQL
ns_getSuiteQLMetadata
```

The first, `ns_runCustomSuiteQL`, is named for running custom SuiteQL. The second, `ns_getSuiteQLMetadata`, is named for getting SuiteQL metadata. Both belong to the set of 17 tools on the listing, which describes itself as a way to connect Claude to NetSuite and use AI to query and analyze NetSuite data.